Samples from four separate experimental runs won't line up for a computational biologist. He needs to merge them, remove the differences caused by the runs themselves, and carry cell labels over from a dataset that is already annotated.

The scvi-tools skill in Anthropic's Bio-Research plugin addresses these jobs. It is a deep learning toolkit for single-cell omics, used for integration, batch correction, label transfer and multi-modal analysis. Merging his samples is integration, removing run-to-run differences is batch correction, and reusing annotations is label transfer.

The skill covers eight models: scVI, scANVI, totalVI, PeakVI, MultiVI, DestVI, veloVI and sysVI. It comes with the plugin, which he installs this way:

```bash
/install anthropics/knowledge-work-plugins bio-research
```